Shortly after a Claude Enterprise admin edits model access, Claude Code's `/model` picker can still show the old list, since it refreshes the next time a session starts. New requests pick up the edit sooner, in roughly a minute. Whatever the admin disables, members never lose every model, because Haiku models can't be switched off. Both behaviors belong to organization model restrictions, supported in Claude Code v2.1.187 and later.